**What automatic recovery cleans up and what it can miss**

Recovering a message thread by hand on the Claude API (beta header `message-threads-2026-08-12`) after a `thread_not_found` 404 means stripping old cache breakpoints, excluding a response stopped by `schema_enforcement_failed`, and resending everything in a new create request. Automatic recovery issues that request a single time and drops earlier turns' `cache_control` breakpoints. The response that failed schema enforcement can still be included, so check for it. The component that behaves this way is the SDK thread helper.